**Q: Two compaction options, one async tool setup on the Claude Messages API: which one is giving me the 400, and why does it persist when nothing is running?**

The `compaction` parameter, called compaction on demand, is the cause. It is not available with async tools. If `messages` holds a running result (sent while a call is in progress) or a late result (delivered later in the conversation), a request that sets `compaction` returns a 400 error. The presence of those results triggers the error, so it continues after every call has ended.

Compaction at a token threshold is supported. That feature is the `compact_20260112` edit, which is separate from the `compaction` parameter. It has its own rule: if a call was still running at a `compaction` block, keep the messages before that block.